**Before each release of a Zoom Rivet project**

Ahead of every release, the TypeDoc and the changelog should be checked again, and Zoom's Rivet sample repositories should be read for their patterns instead of being taken as strictly authoritative. Both pieces of advice come from a skill that validated four Zoom Rivet repositories and noted contradictions among the samples and docs: the Rivet SDK skill of the partner-built Zoom plugin for Claude.